After a month on other assignments, a data engineer returns to a reporting codebase that she last touched in Cowork. The folders look familiar, yet she has lost her sense of how the pieces fit and wants an orientation before changing anything.

`smart-explore`, a skill in the Cowork Memory plugin, is built for getting oriented. It explores a project or codebase using memory as a guide. That memory is the persistent context which Cowork Memory carries across Cowork sessions, so the exploration is steered by what was retained from earlier work. The skill is intended for requests such as "explore this project", "understand the codebase", "give me an overview" and "catch me up on this project". The last phrase describes the engineer's position well, and it is the request she can make when the session opens.